Marcus, an accountant, has Claude download statements from a client portal. Each time, the portal emails him a six-digit code, and he switches to his inbox, copies it and comes back.

On Team and Enterprise plans, Claude can handle the lookup. Users can have Claude find a one-time sign-in code in their connected apps, email for instance, and Claude then offers the code for the user to approve. Marcus still makes the decision; he just skips the trip to the inbox. He should know where the code ends up: any code Claude finds remains in the chat and in any compliance logs. The feature depends on the organization's **One-time sign-in codes** setting, and some organizations don't have it at all, including those with HIPAA, zero data retention, or customer-managed encryption keys enabled.